**A nightly job of mine ended with its Claude Managed Agents session marked `terminated`. Should I assume it crashed and rerun everything?**

Check before you rerun. In Claude Managed Agents, `terminated` is the end state for two very different outcomes: the session completed, or it hit an unrecoverable error. The status value looks identical in both cases, so it cannot tell you whether last night's work succeeded. Fetch the session to find out which outcome you got, and base the rerun decision on that.

What `terminated` does tell you with certainty is that this session is over. The state is irreversible and the session is unusable, so any repeat of the job has to happen in a different session.